A team on `claude-sonnet-4-6`, `claude-opus-4-8`, `claude-opus-4-5-20251101` or `claude-haiku-4-5-20251001` can use Claude Managed Agents tools, and so can a team on `claude-fable-5-2`, `claude-mythos-5-2`, `claude-opus-5-6`, `claude-sonnet-5-6` or `claude-haiku-5-5`; these are some of the supported models. Three platforms offer the tools, each in beta: Amazon Bedrock (without web fetch or web search), Claude Platform on AWS and the Claude API. The beta header for the feature is `managed-agents-2026-04-01`.